**Default state of Search and reference chats**

The **Search and reference chats** toggle in Claude Desktop on third-party (3P) starts on. The exception is a HIPAA-ready organization on the Enterprise Admin Console, where it starts off. A toggle that starts off stops only the search: in a task Claude can still list and read the user's other tasks, and in a chat it can still open other sessions' artifacts. To stop both, list both names in `disabledBuiltinTools`:

```json
[
  "mcp__session_info__list_sessions",
  "mcp__session_info__read_transcript"
]
```